The term *workflow run*, in self-hosted Claude Managed Agents, means one background execution of a script that an agent wrote. That script starts many agents and combines what they return, and it executes on the operator's own server. Workflow runs belong to dynamic workflows, a feature that is in beta. The feature is built for large tasks. For a review of hundreds of documents, for example, the agent's script might start a separate agent for every document.